**Where to put executables in a plugin synced by claude.ai**

A Claude Code plugin that ships executables and is distributed by organization sync (Team or Enterprise plans) should store them somewhere like `scripts/`. Its hooks and MCP server configs then refer to each one as `${CLAUDE_PLUGIN_ROOT}/scripts/<name>`. The location to avoid is a top-level `bin/` directory. If claude.ai finds one, it syncs the marketplace's other plugins and turns this one away, reporting an error that starts with `Plugin contains a top-level bin/ directory`.